Receiving fewer messages than requested doesn't mean a local session transcript is finished: the response may have hit its size limit. A Claude Enterprise integration reading sessions from users' machines through the Compliance API messages endpoint gets up to 100 messages per page by default and can raise `limit` to 1,000. Messages run oldest to newest unless `order=desc` is set. Continue requesting pages with the `page` parameter, and stop only when `next_page` comes back `null`.